Players of a sprawling tabletop strategy game can ask a rules assistant questions mid-match, and its developer attaches the full rulebook to each Claude API call. To shrink the bill, she has started deleting chapters, and answers about rare rules have suffered.

Prompt caching fits better. Repeated context such as the rulebook is read from a cache on later requests. Anthropic's cost and intelligence guide names it the largest "free win", a lever that lowers spend and leaves quality untouched, and recommends turning it on for any workload and any model. In Anthropic's measurements it was usually the largest lever: a 20-issue triage job on Claude Sonnet 5 cost $3.36 USD a run with caching off and $0.57 USD with caching on.

She can restore the chapters and enable caching. Because players pause between questions, she should count the gaps between requests before picking a cache duration.